Zero values for `usage.input_tokens` and `usage.output_tokens` on a message from the Anthropic Python SDK tool runner are expected when that message is a compaction response; what the compaction cost appears in `usage.iterations`. You can identify the message by `stop_reason == "compaction"` and read its summary of the earlier conversation from `message.content[0].content`. It arrives through the same loop as ordinary messages without using up any of the `max_iterations` limit. A runner produces this response after you call `runner.compact_before_next_turn()` with `betas=["compact-2026-09-04"]`, a beta feature.